**Detecting a spend-cap 429 in Go**

Hitting a rate limit and reaching the monthly spend cap both produce a 429 from the Claude API, and on the Messages API the spend-cap response adds an error code. To single out that cause in the Anthropic Go SDK, compare `apierr.ErrorCode()` with the code's own constant, `anthropic.ErrorCodeEnforcedSpendLimitReached`. To react to the status regardless of cause, compare `apierr.StatusCode` with `http.StatusTooManyRequests`. Here `apierr` is a `*anthropic.Error` filled by `errors.As()`.

```go
var apierr *anthropic.Error
if errors.As(err, &apierr) {
	switch {
	case apierr.ErrorCode() == anthropic.ErrorCodeEnforcedSpendLimitReached:
		// monthly spend cap reached
	case apierr.StatusCode == http.StatusTooManyRequests:
		// any other 429
	}
}
```